**Q: Zoom Video SDK in Unity: order of calls?**

The Video SDK Unity 5-Minute Preflight Runbook, from the partner-built Zoom plugin in Anthropic's knowledge-work-plugins repository, gives four steps in this order:

1. Initialize the SDK client or context and register the event listeners.
2. Generate or fetch the session token from the backend.
3. Join the session and establish the media streams.
4. Handle participant, media and control events while the session is active.

Listener registration belongs to the first step, ahead of both the token and the join. The same runbook names a listener binding or ordering issue as one possible cause when media state gets stuck.